`AccessToken` in C# and Go, `accessToken` in Java and PHP, and `access_token` in Python all name the same write-only field on a Claude Managed Agents (beta) vault credential. Five fields are sensitive in this way and are never returned in API responses: `token`, `access_token`, `refresh_token`, `client_secret` and `secret_value`. Java and PHP write the multi-word ones as `accessToken`, `refreshToken`, `clientSecret` and `secretValue`. C# and Go use `Token`, `AccessToken`, `RefreshToken`, `ClientSecret` and `SecretValue`.